# Design note: the edit-and-reload loop for Claude Code extensions

Someone who extends Claude Code changes files or plugins while a session is open, and Claude Code provides commands that pick up those changes without a restart. This note explains which command covers which change.

**Getting Claude ready to write a mod.** `/plugin-authoring`, available from v2.1.287, loads the reference that Claude works from when writing a mod. Claude can also pull that reference in unprompted when you ask for a mod. The command is a skill from a built-in plugin, and you can turn that plugin off in `/plugin`.

**Changing the plugin set.** `/plugin` with no argument brings up the plugin menu, while `list`, `install`, `enable`, `disable` and similar subcommands act directly. After an install, the plugin may already be active, because Claude Code can activate it during the install. The install summary settles the question by saying whether that happened or whether `/reload-plugins` is still needed.

**Two reload commands.**

| | `/reload-plugins [--force]` | `/reload-skills` |
|---|---|---|
| Acts on | All active plugins | Skill and command directories |
| Applies | Pending plugin changes | Skills added or changed on disk mid-session |
| Reports | Counts per reloaded component, plus load errors | Skills available, and how many were added or removed |

**The guard on plugin reloads.** When reloading would alter the set of loaded MCP tools and invalidate the prompt cache, `/reload-plugins` issues a warning and skips. Adding `--force` overrides the guard, so the decision to invalidate the cache stays with the person at the prompt.